**Sorting an NDA or reviewing it by your playbook**

Two different needs come up when an NDA arrives, and Claude has a skill route for each. To learn how much review the agreement calls for, add the Legal plugin and type `/triage-nda` in a chat. To have your team's playbook steps carried out on the draft, use a skill that you saved from one of your own reviews, such as `nda-first-review`. A skill teaches Claude to perform one task in a set way.